`.version` is the response field that tells a Claude Managed Agents developer which version number an agent is at. It comes back from `agents.create()` and from `agents.update()`, and the value is best stored next to the `agent_id` so that later sessions can be pinned to it. When the agent already exists and no number was saved, `GET /v1/agents/{id}` returns the current latest version in the same field.